ERP records, documents and CAD data each have their own route into a plant's Claude workflow. For enterprise resource planning (ERP) records the choice is between Infor M3 and Oracle NetSuite. Design and machining work, CAD and CAM, goes through Autodesk Fusion. Mail, documents and the export landing folder come from Microsoft 365. Each has to be connected before it can be used, and together they are the four connectors that the Claude for Manufacturing plugin works with.